AI Oriented Architecture, abbreviated AIOA, is an architecture that Tatsuto Fujii and Kentaro Someya built at Mizuho Financial Group, together with an agent platform. According to the description of their Code with Claude session, the work was built to meet financial-grade governance and auditability. In that session, the two speakers walk through both AIOA and the agent platform.